Nobody left at a wedding-planning startup remembers every place where its codebase calls Claude, and the new hire who must move it to Claude Opus 5.6 has started a spreadsheet of search results by hand.

The `/claude-api` command lets Claude help through plain-language requests. A cautious first step reports problems without touching files:

```text
/claude-api list what breaks moving to claude-opus-5-6. Don't edit code.
```

After reviewing the list, she can ask for the migration itself:

```text
/claude-api migrate this project to claude-opus-5-6
```

Prompts get their own request, limited to changes that she approves:

```text
/claude-api update this project's prompts for claude-opus-5-6. Only fix behavior that I confirm.
```

The command also starts new work. To try Claude Opus 5.6 apart from the production code, she can enter `/claude-api build a small app that uses claude-opus-5-6`.